Designing the approval page for a note-taking service's Claude connector, Olu wants it minimal: the app's name, a list of permissions, and an Allow button. He dropped the line showing where the user goes after clicking, since it looked technical.

That line needs to come back. The page is the OAuth consent screen for a remote MCP server, and the MCP authorization spec requires it to display the redirect URI's hostname clearly. The redirect URI is the address the user returns to after approving, such as `claude.ai` for the hosted Claude apps or `localhost` for Claude Code.

The spec also recommends an extra warning when the only registered redirect URIs are loopback addresses, meaning addresses on the user's own machine. The reason is that any local process can bind a port and claim to be the client. Olu restores the hostname and adds the warning for loopback-only clients.